**How do I kick someone out of one workspace through the Claude API?**

Use the Delete Workspace Member endpoint. In the Claude API, a user's membership in a workspace is removed by sending an HTTP `DELETE` request to this path:

```
DELETE /v1/organizations/workspaces/{workspace_id}/members/{user_id}
```

Replace `{workspace_id}` with the ID of the workspace and `{user_id}` with the ID of the user who should lose membership. The path sits under `/v1/organizations/`, and the full URL starts with `https://api.anthropic.com`. When the removal works, the API answers with HTTP 200 and an object whose `type` is `"workspace_member_deleted"`, along with the user ID and workspace ID that were involved.